**Fetching the organization record from TypeScript (beta)**

The endpoint GET /v1/organizations/me has the fixed word `me` at the end of its path and no placeholder to fill in, and its result is typed `BetaOrganization`. Calling it through the Anthropic TypeScript SDK requires no arguments at all. The beta method is `retrieve`, reached on the singular namespace `client.beta.organization`, even though the URL uses the plural `organizations`.

```ts
// GET /v1/organizations/me
client.beta.organization.retrieve()
```